The "attention dead zone" is the middle of the context window, the region where a large language model is most likely to lose information. Every piece of context added to a prompt pushes other pieces further into that zone. For this reason, "just give it more context" is not always the answer when prompting Claude: new material can move something important away from the edges of the window, which transformer attention patterns weight more heavily.